**Three ways to replace a Claude Tag secret, and what each records**

What replaced the secret decides both the fate of a Claude Tag credential's `id` and the Activity Feed event.

| What replaced the secret | `id` | Event |
| --- | --- | --- |
| A Claude Tag API request | Kept | `ccr_agent_proxy_credential_updated` |
| A person entering it in claude.ai | New | `ccr_agent_proxy_credential_rotated` |
| A sign-in or automatic renewal for an `oauth2_authorization_code` credential | Kept | `ccr_agent_proxy_credential_rotated`, without a Bundle ID |

A sign-in for an `mcp_oauth` credential differs again and shows as one creation and one deletion. Only Claude Enterprise organizations have the Claude Tag API, which is in beta.